The configuration directory is where the Anthropic SDK keeps profiles, the named configuration files it shares with the `ant` CLI. The SDK looks for the directory in a fixed order:

1. `$ANTHROPIC_CONFIG_DIR`
2. `~/.config/anthropic` on Linux and macOS
3. `%APPDATA%\Anthropic` on Windows

The environment variable comes first on the list, so its value wins over the location tied to the operating system.